The Agents module is the last topic module of "Claude with Amazon Bedrock" on Claude Academy, placed just before the final assessment. It contains seven lessons: Claude Code in action, Enhancements with MCP servers, Parallelizing Claude Code, Automated debugging, Computer Use, How Computer Use works, and Qualities of agents. MCP in the second title stands for Model Context Protocol, the subject of the preceding module.